**Two consultants reviewed our Claude API spend. One promised a dollar range, the other only said "large, medium, small." Was the second one lazy?**

Probably not, since they may have had different evidence. A savings ceiling is the most a cost lever such as prompt caching or batching could save, and the data behind it limits how precisely it can be stated. Someone working from usage and cost reports can give a dollar range and label it `measured`. With app-side `usage` logs, or just a bill total you reported, the honest unit is a percentage of the current bill. A reviewer who could only read your code has grounds for relative buckets and nothing more specific. Ask each consultant which of the three they had.